Donors fund a nonprofit's legislative-summary bot, and the board has set a hard ceiling per bill. The developer's plan for Claude Managed Agents is a watchdog loop: read the session's `usage`, compare it with the ceiling, and send `user.interrupt` once the number is too high.

A session budget is the right tool for a spend limit. The platform's gate runs before each model request: it checks whether consumed list cost has reached the cap and pauses the thread if so. A watchdog only sees spending whenever it happens to poll.

The developer creates the session with a budget, whose amount is in cents ("500" is $5). At the cap, the session goes idle with `stop_reason: budget_reached` rather than terminating. No event resumes it. Changing the budget to a value above the consumed list cost, or removing it with `"budget": null`, resumes the paused work automatically.